"Where did my tool-call numbers go?" asks a developer whose Claude agent looks up flight delays for an airport shuttle service. She built her eval with the `/claude-api build-eval` workflow, picked latency and refusals when asked which extra measurements mattered, and now finds no column for tool calls.

That result follows from her selection. In this workflow, side-channel metrics are the per-case measurements logged besides output quality, such as output length, tool-call count, cost and latency. The ones chosen become `perf_fields` in `_state.json`. They appear as columns in two places: the report (in the full viewer) and the status table of hillclimb, the process of improving the app over rounds against the eval. Metrics that weren't chosen are not shown.

To see tool-call count in those views, she needs it among the chosen metrics. Checking `perf_fields` in `_state.json` tells her which ones are currently selected.